**We deliver Claude Desktop on 3P settings from a bootstrap server, and our local MCP server's settings wait for each user's approval. The team using MDM never sees this. Why?**

The `command`, `args`, `env` and `envHelper` fields of a `stdio` (local command) entry in `managedMcpServers` are marked as requiring consent. A value for any of them that arrives from a bootstrap server applies only after the user approves it.

The exception is when machine-scoped device management set that bootstrap server's address. The `trustBootstrapDelivery` key overrides this default behavior.

Your MDM colleagues see nothing because values set in an MDM profile need no approval. The same holds for values in the local configuration file or the Enterprise Admin Console.